**Q: Competitive advantage in the bio-research plugin's parameter strategy just means owning data nobody else has, right?**

That is only one of four possibilities. Anthropic's bio-research plugin includes a Parameter Fixation Strategy reference that asks "What's your competitive advantage?" as one way to decide which project parameter (system, question, tool, application and so on) to hold fixed. It lists four possible sources of that advantage: unique resource access, a rare skill combination, proprietary data or reagents, and a first-mover opportunity. A scientist without proprietary data still has three prompts to consider: whether they can reach resources that others cannot, whether their mix of skills is rare, and whether they have a chance to move first.